**The `config` and `handler` exports**

`config` and `handler` are the two exports of every action template file in the Claude Agent SDK email-agent demo, written in TypeScript. `config` is an `ActionTemplate` holding the template's metadata and parameter schema. `handler` is an async function that executes the action. The types come from `"../types"`.

```typescript
import type { ActionTemplate, ActionContext, ActionResult } from "../types";

export const config: ActionTemplate = {
  id: "example_action",
  name: "Example Action Template",
  description: "What this template does",
  parameterSchema: {
    type: "object",
    properties: {
      recipient: { type: "string", description: "Email recipient" }
    },
    required: ["recipient"]
  }
};

export async function handler(
  params: Record<string, any>,
  context: ActionContext
): Promise<ActionResult> {
  return { success: true, message: "Action completed successfully" };
}
```